**Q: Total beginner here. Am I right that the Lens Studio AI extension for Claude can make a whole Snapchat Lens if I just describe it, and that I can then change things by chatting?**

Yes, according to its Claude marketplace listing. Among its key features, the listing says the Lens Studio AI extension can build complete Lenses from text descriptions. It also says you can manipulate scene objects, components, and assets conversationally, which covers the changes you would make after that first build. The Lenses in question are for Snapchat and Spectacles. Before installing the extension, launch Lens Studio 5.15 or later, because it needs an active session to connect properly.